**Q: How do I revoke an app's ongoing access to my Claude name and email? Does that wipe my data there?**

The action is called unlinking, and it applies to apps that kept ongoing access through Sign in with Claude (beta).

1. Go to Settings > Account in Claude, or Settings > Profile in the Claude Console.
2. Find **External apps you signed in to with Claude**.
3. Open the menu beside the app and select "Unlink."
4. Click "Unlink" again to confirm.

After that, the app can't check your Claude details again. It doesn't wipe anything, though: your account and data with the app remain, and unlinking doesn't log you out of it.